**Costs of short and long MCP webhook lifetimes**

Long-lived webhook subscriptions cost an MCP server storage and delay the cleanup of abandoned ones, a burden that grows as O(TTL). Short-lived ones cost only refresh calls, which shrink as O(1/TTL) and hardly matter at reasonable values. From this imbalance, SEP-3415 (the MCP Events Extension proposal, created 2026-10-05) concludes that finite grants between a few minutes and roughly one day cover most deployments. Nothing forbids longer: a client can still send a larger `ttlMs` to `events/subscribe`, and the server MAY reflect it in `refreshBefore`.